A warehouse auditing tool lets an agent look up stock levels through a function that lives in the developer's own backend. The first draft executes every lookup request it sees, without checking whether the call was permitted. In Claude Managed Agents (beta), such a function is a custom tool, and a request for it reaches the client as an `agent.custom_tool_use` event. A loop that follows dynamic workflow runs (jobs the agent starts for work with many pieces) runs and answers the call on arrival only when `event.evaluated_permission` is `"allow"`. In Python:

```python
match event.type:
    case "agent.custom_tool_use" if event.evaluated_permission == "allow":
        result = call_tool(event.name, event.input)
```

The developer writes `call_tool()`, which takes the tool's name and input and returns its result as text. That text goes back in a `user.custom_tool_result` event. Calls whose permission is `ask` need a separate branch.